# The Get Cost By Dimension endpoint in the Claude API

Get Cost By Dimension is a beta endpoint of the Claude API, called as `GET /v1/organizations/analytics/cost`. It reports what an organization spent, in USD, over a date range, split by dimensions that the caller chooses. The report covers all cost, including cost that cannot be attributed to a seat user.

**Access.** A request needs an API key with the `read:analytics` scope or an Admin API key. An organization with HIPAA readiness enabled cannot use the endpoint and receives a 400 error. When a parent organization reports across its child organizations, the children with HIPAA readiness enabled are left out. If the parent has children and every one of them has HIPAA readiness enabled, the request returns a 400 error.

**Shape of the result.** A dimension is an attribute passed in `group_by[]`. The response holds one row for each combination of dimension values that has cost in the range, and one per time bucket as well when `time_bucket_width` is set. Rows are ranked by spend or ordered by time bucket. The result is not a capped top set: every combination arrives across pages. A request with neither `group_by[]` nor `time_bucket_width` yields a single row for the whole range.

**Dimensions.** A request can use at most 5, with `cost_type` and `token_type` exempt from the count. The available values include:

- Identity: `actor`, `actor_type`, `api_key_id`, `organization_id`, `rbac_group_id`
- Claude Managed Agents and sessions: `agent_id`, `deployment_id`, `environment_id`, `session_id`
- claude.ai and Slack: `claude_project_id`, `claude_tag_category`, `claude_tag_user_id`, `slack_channel_id`
- Model and pricing: `model`, `product`, `context_window`, `inference_geo`, `service_tier`, `speed`
- Cost components: `cost_type`, `token_type`